**Q: How does dd-checklist record where each diligence item stands?**

Anthropic's `dd-checklist` skill, in the private-equity plugin of anthropics/financial-services, tracks every item in a table with six columns: Item, Workstream, Priority, Status, Owner and Notes. Its sample table looks like this:

| Item | Workstream | Priority | Status | Owner | Notes |
|---|---|---|---|---|---|
| QoE report | Financial | P0 | Pending | | |
| Customer interviews | Commercial | P0 | In Progress | | 3 of 10 complete |

QoE stands for quality of earnings. The skill lists the status options as Not Started → Requested → Received → In Review → Complete → Red Flag. The two sample rows use "Pending" and "In Progress", labels that are not among those six options.